**The usage figures that refused to drop**

A rental-apartment scout has Claude read property pages and extract rent and pet policies. After one configuration change, the JSON responses shrank sharply, and the developer promised the founder lower token usage. The `usage` numbers stayed flat.

The change was this web fetch tool definition for the Claude API:

```json
{
  "type": "web_fetch_20260318",
  "name": "web_fetch",
  "response_inclusion": "excluded"
}
```

The `response_inclusion` parameter (version `web_fetch_20260318` or later, default `"full"`) only decides what the response shows. Setting `"excluded"` removes the nested fetch request and result blocks that a completed code execution call consumed. Token usage is unaffected, because Claude reads the output of that code rather than those blocks.

For controlling tokens on large documents, the tool has `max_content_tokens`, an approximate cap that truncates fetched text but does not apply to binary content such as PDFs.